Adding `--url http://localhost:8080` together with `network_mode: "service:mcp-proxy"` to the cloudflared service gives cloudflared the local target that it was missing. You need this change in an MCP tunnel stack on Claude Platform (research preview) when two symptoms appear together: the caller of the tunnel receives HTTP 500, and the cloudflared logs contain the line `No ingress rules were defined`.